**What actually triggers a version bump on an agent in Claude Managed Agents? Starting sessions? Elapsed time? Something else?**

The trigger is a change to the agent itself: an update that changes the agent creates a new version. In Claude Managed Agents (beta), each version of an agent is immutable, so a modified configuration has to be stored as a fresh version. Replacing the system prompt is a typical case. Suppose the agent was created with "You are a helpful coding assistant." This Java SDK call changes that text, so it meets the condition:

```java
var updatedAgent = client.beta().agents().update(agent.id(), AgentUpdateParams.builder()
    .version(agent.version())
    .system("You are a helpful coding agent. Always write tests.")
    .build());
```

`AgentUpdateParams` comes from `com.anthropic.models.beta.agents`, and `updatedAgent.version()` tells you the resulting version.